Knowing what is actually running on your machine underlies every other defense for local Model Context Protocol (MCP) servers. Three checks get you there: delete entries for servers you have stopped using, verify the origin of each one you keep, and make sure every kept server has a pinned version. All three are done by opening the MCP configuration of your client, and this cleanup is the most important single action for local MCP server security.